Weeks ago, Hana changed how hard Claude Code works and no longer remembers what she picked. Now she is benchmarking a small scripting job for her analytics team and needs one run at whatever the model would do out of the box.

The control is the effort level in Claude Code, and `/effort auto` resets it to the model's default. She launches with plain `claude`, passing no level, and then runs the command inside the session. In a three-run comparison of low, default and max, this is the second run, started from the low run's folder:

```bash
cd .. && mkdir effort-default && cd effort-default && claude
```

```text
/effort auto
```

The second step matters because a level from low through xhigh that was set earlier with `/effort` carries over into later sessions. Launching `claude` alone could leave Hana on her forgotten choice.